**We stream responses that include tool calls, and I remember something changing in how the AWS TypeScript package handles tool arguments that have only partly arrived. What changed, and when?**

You are thinking of version 0.5.0 of the AWS SDK package in Anthropic's TypeScript SDK repository (`packages/aws-sdk` in `anthropic-sdk-typescript`), released on 2026-06-18. It changed streaming so that partial tool JSON input, meaning the still incomplete JSON input for a tool call during a stream, was parsed lazily. This streaming change was the only feature listed for 0.5.0. The release sat between 0.4.0 (2026-06-05) and 0.6.0 (2026-06-30).